Leila is a support engineer for a delivery company's call center. While chasing a bug she wants a small tool that shows the logged entries for the center's stored values, opens one entry, and clears out those left over from her tests.

Zoom Contact Center calls these variable logs. The Zoom plugin for Claude in Anthropic's knowledge-work-plugins repository records their OAuth scopes, the permission strings an app needs per call, in `granular-scopes.md`. There are three endpoints with three different scopes:

- List variable logs: `contact_center:read:list_variable_logs:admin`
- Get a variable log: `contact_center:read:variable_log:admin`
- Delete a variable log: `contact_center:delete:variable_log:admin`

These differ from the scopes for variables themselves, such as `contact_center:read:variable:admin`. Leila's tool lists, opens and deletes, so she requests all three log scopes. A view-only version would leave out the delete scope.